**Subject prefix as a test before pinning a Claude Tag agent**

Your **Subject prefix** is the string that an agent's full subject must start with before you add it to a rule in Claude Tag's federated agent access:

```
wimse://identity.anthropic.com/org/<your organization ID>/agent/
```

Check each new subject against it. A subject that fails the check shouldn't be added, and any subject already in the rule that fails it should be removed.